**Q: Our worker process needs `environments.processWork`. That sounds privileged, so I assumed admin only. Right?**

It isn't limited to admins. On Claude Models on Google Cloud (Anthropic managed), `environments.processWork` is part of `roles/claude.user` (Claude User), the middle one of the three predefined IAM roles. That role starts with everything in `roles/claude.viewer`, meaning all the read-only `get` and `list` permissions on workspace resources, and adds every other permission on workspace resources. Besides `environments.processWork`, examples are `messages.create` for sending messages and `messages.countTokens` for counting tokens. What `roles/claude.admin` adds is the set of permissions checked on your Anthropic organization, which your worker doesn't need in order to hold this one. Grant `roles/claude.user` on the Google Cloud project.